**Read, Edit and Write on unresolvable paths (Claude Code)**

Claude Code's Read, Edit, and Write tools refuse to operate on a path when Claude Code can't determine where that path leads on disk. One cause is a set of symlinks on the path that form a loop. A second safeguard applies after a permission check passes: when a tool opens the approved file, it confirms that the path still resolves to the same location that the check approved.